**After deleting a Claude project through the Compliance API, I see a `type` field in the response. Does it take different values that I need to handle?**

It has only one value. In the response from Anthropic's Compliance API Delete project endpoint (`DELETE /v1/compliance/apps/projects/{project_id}`), `type` is a constant string that confirms the deletion. It reads `"claude_project_deleted"`, and that same string is its default.

The field is marked optional, so write your parsing code to tolerate a response that lacks it. To learn which project was removed, read `claude_project_id` from the same response, because `type` says only that a Claude project was deleted.